A freelance developer has been writing agent conversations to Redis by hand, looping over messages and pushing each one himself. He would rather have the Claude Agent SDK for TypeScript do the saving.

The SDK accepts a `SessionStore`, an adapter that stores session transcripts in a backend. Reference adapters for S3, Redis and Postgres sit under `examples/session-stores/` in the `anthropics/claude-agent-sdk-typescript` repository, kept there so the SDK package stays free of heavyweight optional dependencies. He copies the `redis/` directory (the adapter itself follows the pattern `src/{Backend}SessionStore.ts`), installs `ioredis`, and passes the store to `query()`:

```typescript
import Redis from 'ioredis'
import { query } from '@anthropic-ai/claude-agent-sdk'
import { RedisSessionStore } from './RedisSessionStore.js'

const store = new RedisSessionStore({
  client: new Redis({ host: 'localhost', port: 6379 }),
  prefix: 'transcripts',
})

for await (const message of query({
  prompt: 'Hello!',
  options: { sessionStore: store },
})) {
  if (message.type === 'result' && message.subtype === 'success') {
    console.log(message.result)
  }
}
```

The adapter is reference code, not maintained as production code.